The Zoom plugin in Anthropic's knowledge-work-plugins GitHub repository, found under `partner-built/zoom-plugin`, is a Claude plugin for planning, building and debugging Zoom integrations. Its rest-api skill contains a reference file on recordings, `skills/rest-api/references/recordings.md`. That file covers the Zoom REST API endpoints for accessing and managing Zoom cloud recordings, along with the recording file types, the download request and the required scopes.